Forgetting to type a task does not stop the script from starting work. The agent receives this prompt: "Explore the current directory, then give a thorough review: what it does, code-quality issues, and concrete improvements." Since the agents use unsandboxed bash, check which directory you are in before pressing Enter. Supplying a first argument replaces that prompt, because `sys.argv[1]` takes priority. This default belongs to `orchestration_mode.py`, the Python example that builds a multiagent orchestration mode on the Claude API.